**Two exceptions to helper header naming in the Zoom Video SDK for Linux**

Sending raw audio data and using the command channel each have an essential header in the Zoom Video SDK for Linux whose file name breaks the usual pattern. Most headers in the `helpers/` folder end in `_helper_interface.h`, but these two end in `_interface.h` with no `_helper` before it. Going by the Zoom plugin in Anthropic's knowledge-work-plugins repository, raw audio sending maps to `helpers/zoom_video_sdk_audio_send_rawdata_interface.h` and the command channel maps to `helpers/zoom_video_sdk_cmd_channel_interface.h`.

```cpp
#include "helpers/zoom_video_sdk_audio_send_rawdata_interface.h" // sending raw audio data
#include "helpers/zoom_video_sdk_cmd_channel_interface.h"        // command channel
```